**Seeing when exports were started or opened**

Starting an audit log export and retrieving the resulting file are two separate events in the Claude API's `GET /v1/compliance/activities` feed. The initiation carries the type `audit_log_export_started`, and access or download of the file through its signed URL carries the type `audit_log_export_accessed`. Access to a Claude Code network activity export is tracked for the particular hour concerned, under the Compliance API type `ccr_agent_proxy_network_events_listed`.